**Q: I have three steps that happen in sequence in my html-plan page. I figured there must be a dedicated steps block, or that I'm supposed to chain them in `doc-flow`. Which is it?**

Neither. For a few steps in order, the blocks reference of the html-plan skill (html-plan plugin, GitHub repository anthropics/claude-plugins-community) says to use plain cards rather than a special block:

```html
<div class="cols"><div class="card"><h4>1 · Reader</h4><p>…</p></div>…</div>
```

Each step gets a `<div class="card">` with a numbered `<h4>` heading and a paragraph, and the cards all sit inside `<div class="cols">`. The `doc-flow` block has a different job: it shows parts of a system and how they connect.